**Troubleshooting: a memory is missing from a Claude Managed Agents memory store**

*Situation.* A memory store is workspace-scoped persistent memory that outlives individual sessions, and each memory in it is a text document at a path. One document that agents relied on yesterday no longer shows up in the store's list of memories.

*Where the evidence is.* Every mutation in the store leaves a memory version, an immutable snapshot whose ID begins with `memver_`. These snapshots exist for auditing and rollback. Removal counts as a mutation: the `operation` on a version is `created`, `modified` or `deleted`.

*Step 1: isolate the deletions.* Call ListMemoryVersions with the `operation` filter. The endpoint hangs off the store, so the request needs only the store's ID:

```
GET /v1/memory_stores/{memory_store_id}/memory_versions?operation=deleted
anthropic-beta: agent-memory-2026-07-22
```

Results come newest-first, so recent deletions lead the list. Adding `created_at_gte` and `created_at_lte` narrows them to a time window.

*Step 2: test a suspect.* Repeat the request with `session_id` if a particular session is in doubt, or with `api_key_id` if an integration's key is.

*Step 3: read the history.* Filter by `memory_id` to see the versions of that one memory, pick an earlier `created` or `modified` snapshot, and fetch it with GetMemoryVersion:

```
GET /v1/memory_stores/{memory_store_id}/memory_versions/{version_id}
```

That response carries the fields from the list plus the full `content`.

*Header note.* Memory store endpoints are in beta under `agent-memory-2026-07-22`. Sending `managed-agents-2026-04-01` alongside it on the same request returns a 400. The usual `anthropic-version` header and API key are also required.